**I'd like to polish the wording of a progress reminder I already sent to Claude Fable 5.2 earlier in the conversation. OK to edit it in place?**

No. Rewording a past reminder, or removing it, edits an earlier turn, and that invalidates the thinking blocks after it. By default, the Messages API then rejects the request. Each reminder stays in `messages` exactly as sent on all later requests, and your improved wording goes into the next reminder you append. Send these reminders as turn-scoped system messages by setting `clear_at: "next_user_message"`. The feature is in beta, needs the `mid-conversation-system-clear-at-2026-08-21` header, and applies where your platform supports mid-conversation system messages.